`status: success` on a Canva autofill job means only that Canva accepted the request and produced a design. It does not mean the design contains the right images, warns the gotchas file of the social-content-engine skill in Anthropic's small-business plugin. If an `asset_id` was empty, stale or wrong-typed, the job still returns that status and the design renders with default placeholder graphics. The file marks this check as insufficient:

```
Job status: success ✓
result.design.id: present ✓
→ Present to owner
```